A certificate authority (CA) with no recorded fingerprint can explain exactly one entry under **Certificates** in a Claude Enterprise MCP tunnel check, and only under conditions. A running proxy must possibly still serve it. One of the extra-CA cases must also hold: a failed or unfinished replacement or a lost CA, an install that has connected to the tunnel printing nothing or a fingerprint the Owner can't find, or a return to the old CA. This applies to the old CA or the new one alike.